**My lead says to make Claude quote first on anything over 100k tokens. Is that the right cutoff?**

The recommended line sits much lower, at 20k tokens. Once a task involves a document longer than that, ask Claude to extract word-for-word quotes before it performs the task itself. A 30k-token equipment manual or a 60k-token research report already qualifies, and a 100k rule would skip both.

The quote step grounds Claude's response in the actual text, and that grounding reduces hallucinations, which are statements that are factually incorrect or inconsistent with the given context. In practice the prompt has two parts: extract the exact quotes relevant to the question, then do the analysis using those quotes. Some errors can still get through, so validate any critical information in the result.